Clarity is the goal when a Claude user has connected many external services at once, for example documentation systems alongside project management tools. Arranging those connections according to what they are used for, or according to the project they belong to, is the advised way to keep it. The connections in question are Custom Connectors, which bridge Claude and remote MCP (Model Context Protocol) servers hosted on the internet.